Hana, a computational biologist, tried an AI tool on an analysis and got back a tidy number with no indication of how it was produced. She redid the work by hand because she could not verify it, and she now wonders which skills would make AI help worth having.

The Claude Academy course AI Fluency for Scientists (beta) lists three abilities that learners should have by the end. They can ask for answers they can check, with the code, assumptions and sources shown, which addresses Hana's problem directly. They can get help analyzing sensitive data without sharing the data itself. They can also hand off a whole workflow and test whether the result deserves their trust.

The course has 40 lessons, takes about 3 hours, and needs no AI experience.